# Automatic import of earlier third-party sessions in Claude Desktop

Claude Desktop on third-party (3P) is the desktop app running in third-party mode, with an organization's own inference provider. A computer that ran the app under an earlier third-party configuration can still hold chats, tasks, and Code sessions from that period. Claude Desktop can copy them into the current history automatically.

Whether the copy runs depends on the deployment. For an organization managed from the Enterprise Admin Console, the default is on or off according to the inference provider, and the administrator can change it. Every other deployment gets the copy only when the administrator turns it on.

The copy happens a single time per computer. It starts in the background shortly after the app launches, and the copied sessions then show up in the sidebar. The originals remain in their old location, and any session already imported under the new configuration is skipped.

How much arrives depends on the app version. From 5.11492.0 onward, projects, live artifacts, and the other migrated items come along with the sessions. Versions before 5.11492.0 left some items out or brought them in a different form. Updating afterward does not alter what already arrived, though an update can bring some of the missing items.

The automatic copy handles data stored on the computer under an earlier third-party configuration. Conversations and projects from claude.ai come in through the import wizard, which is also the tool for any local sessions that the automatic copy left out.